Wall-clock time on a Claude API task can be controlled by cutting the task off or by letting the model watch the clock. Cutting it off is done by the application's own code once a set number of seconds passes, without the model's knowledge, and is called a task timeout (a stop). Letting the model watch means showing it the elapsed time, which it can pace itself to but which compels nothing (a signal).